A digest run that starts each work week, Mondays at 9:00 Pacific, needs three pieces of information in a Claude Managed Agents deployment: the kind of schedule, the recurring time and the time zone. The Field monitor quickstart supplies them as `cron`, a five-field expression and `America/Los_Angeles`. All three go in the deployment YAML, grouped under the key `schedule`:

```yaml
schedule:
  type: cron
  expression: "0 9 * * 1"
  timezone: America/Los_Angeles
```